`payload` is the field of a Zoom webhook event that contains `account_id` and an `object`, according to the webhooks reference of the Zoom plugin, a partner-built Claude plugin in anthropics/knowledge-work-plugins. In the reference's sample `meeting.started` event, `object` has four fields: `id`, `topic`, `host_id` and `start_time`.

```json
"payload": {
  "account_id": "account_id",
  "object": {
    "id": "meeting_id",
    "topic": "Meeting Topic",
    "host_id": "host_user_id",
    "start_time": "2024-01-15T10:00:00Z"
  }
}
```